**`CreateTaskResult` requires the capability on the same request**

`CreateTaskResult`, the task-handle result of the Model Context Protocol Tasks extension, is restricted by a per-request rule in SEP-2663 (created 2026-04-27). A server MUST NOT return it to a client that left the `io.modelcontextprotocol/tasks` capability off the request being answered. Prior declarations do not change this: only what the client included on that request counts. SEP-2663 is kept as a Final historical record, and the current MCP specification is the authority on requirements.